Building a chat bot that shows colleagues the Workspace roster a few names at a time, Darius needs a "previous" command. He has been caching every earlier screen in memory so that the bot can step back.

That cache is unnecessary with the Claude API's List Workspace Members endpoint, a beta organization endpoint. Each response includes `first_id`, the first ID in the `data` list of members. Sending that value as the `before_id` query parameter on the following request fetches the previous page. With the value saved as `FIRST_ID`, the bot calls:

```bash
curl "https://api.anthropic.com/v1/organizations/workspaces/$WORKSPACE_ID/members?before_id=$FIRST_ID" \
    -H 'anthropic-version: 2026-10-21' \
    -H "Authorization: Bearer $ANTHROPIC_API_KEY"
```

The type of `first_id` is string or null, so Darius has the bot check for null before it builds the request.